**PowerShell variables in `cmd` deletion targets (Claude Code)**

A PowerShell variable that follows literal text in the target of a `cmd` deletion command is treated as empty by Claude Code. The rule belongs to the check on `rd`, `rmdir`, `del` and `erase` run through `cmd` from the PowerShell tool, which requires v2.1.283 or later and is on by default. Consider this command:

```powershell
cmd /c rd /s /q "C:\$name"
```

With `$name` read as empty, the target becomes `C:\`. A drive root is a system path, so Claude Code denies the command in every permission mode without asking.